The thought "I wouldn't say it like that" while editing a draft from Claude is the cue to pass a correction back. Doing so each time, for a few weeks, brings drafts to the point where they need hardly any editing. In Claude Cowork there are two ways: saying "remember that," which has Claude store the change in the skill's memory, or asking Claude directly to add the rule to `/my-voice`, the person's saved voice profile.